**Q: Our org is able to submit Claude Batch API jobs from our Enterprise Frontier Safeguards workspace. I figured they get the same treatment as normal requests. Any catches?**

There are two. Enterprise Frontier Safeguards (EFS), in beta, is Zero Data Retention (ZDR), but batches aren't eligible for ZDR. Anthropic stores a batch's prompts and responses outside your bucket for up to 29 days.

The second catch concerns review. Your team can't review batch requests, because batches have no Transcript, which is the readable copy of a prompt and response.

These limits apply to organizations that can use the Batch API in an EFS workspace; some can't use it there at all. The alternative is sending each request separately through the Messages API.